# Prompt Review: A Request for Calculus Materials in Claude

An instructor drafted this message for a chat in the Claude app, with nothing attached:

```
Create a LaTeX document.
```

**Comment 1: no context is attached.** Claude needs the raw material. Upload photos of the handwritten notes or equations, or existing course materials that are relevant. A JPEG of notes and a PDF of the class syllabus are examples of suitable files.

**Comment 2: the task is undescribed.** Say what kind of course materials you want, drawing on the notes and the course objectives. A math professor could ask for a professional-looking document like a published textbook page, with precise equations and colored boxes, and then a PDF conversion.

**Comment 3: the framing invites default output.** A specific design goal helps avoid it. Use wording such as "match the visual sophistication of Stewart's Calculus" or "design this like a premium calculus textbook from a major publisher."

**Comment 4: the boxes are unspecified.** Ask explicitly for the `tcolorbox` LaTeX package for theorem and example boxes. Compared with standard LaTeX rectangles, it puts spacing, rounded corners, borders and colors under your control, which makes materials look professionally typeset.

**Revised message, sent with the notes and syllabus attached:**

```
I'm a math professor converting my handwritten integration notes
into course materials. Craft a LaTeX document with precise equations
and design this like a premium calculus textbook from a major
publisher. Use the tcolorbox package for colored theorem and example
boxes, then convert it to PDF.
```